Tomás, a legal systems analyst, has to brief his director on the operations Claude could run on case records if the department connects it to Mitratech TeamConnect. He wants exact names.

The Claude marketplace listing for the Mitratech Legal plugin names its tools, the operations available to Claude. They include:

```
create_record
delete_record
create_matter_involved
change_project_phase
```

Alongside these are record tools such as:

```
get_record
get_record_subresource
get_record_categories
get_document_content
find_contact_identity
```

Tomás can copy both groups into his briefing with two statements from the same listing. Most of the plugin's tools only read data, and Claude asks for the user's approval before any tool that creates, changes or deletes a record in TeamConnect.